A museum's audio-guide app calls Claude with a key tied to its production workspace. A developer reuses that key in a new script that should report the organization's request and token ceilings, and the script doesn't work.

The key is the cause. The script calls the Rate Limits API, whose endpoints are part of the Admin API and require Admin API credentials. Keys scoped to a single workspace, including workspace keys, don't work with them. These credentials do:

* a Console Admin API key
* an access token with the `org:admin` scope
* a personal key or a service account key scoped to the organization

A personal or service account key has the permissions of its user or service account, so what the script may do with such a key depends on who or what the key belongs to.